An IT consultant, Amara, sets up the same kind of remote MCP server in Claude Desktop on 3P for three clients and wonders whether to paste a Microsoft directory ID into each configuration.

The key in question is `oauth.tenantId`, part of a `managedMcpServers` entry that uses **Bring your own client** OAuth. The answer differs per client:

- The first client registered a single-tenant Entra app. Here `tenantId` is required.
- The second uses a non-Microsoft identity provider. The field stays blank, as it also does for multi-tenant Entra apps.
- The third has a GCC High tenant. For GCC High or DoD tenants, `tenantId` is left unset, and the tenant ID goes into `oauth.authorizationServer` instead:

```json
"oauth": {
  "mode": "byo",
  "clientId": "<client-id>",
  "authorizationServer": ["https://login.microsoftonline.us/<tenant-id>/v2.0"]
}
```

When Amara does set `tenantId`, she must also set `oauth.scope`.